# Where an agent's abilities come from in Claude Managed Agents

In Claude Managed Agents, Anthropic runs the agent loop and the developer supplies an agent config. Four parts of that config determine what the agent is able to do, and they differ in who does the work.

**The prebuilt toolset.** One entry, `agent_toolset_20260401`, supplies eight tools. Six of them handle commands and files: `bash`, `read`, `write`, `edit`, `glob` and `grep`. The other two, `web_fetch` and `web_search`, reach the web. Written bare as `{type: agent_toolset_20260401}`, the entry switches on the whole set of eight, the web pair included.

**MCP servers.** A third-party service that the job names, such as GitHub, Linear or Slack, is reached through an MCP server. Every server brings a credential with it. Linear MCP, for instance, needs a Linear API token. The need is noted while the agent is being designed, and the credential itself is supplied later, at session setup.

**Custom tools.** These exist for one situation: the developer's own application has to answer the call. A custom tool is declared with a name, a description and an input schema. The code that handles the call lives in the developer's app.

**Skills.** When a job produces a spreadsheet, a document, a slide deck or a PDF, the matching prebuilt skill is `xlsx`, `docx`, `pptx` or `pdf`. A custom skill is referenced by its `skill_id`. A session holds at most 500 skills, and prebuilt and custom skills count toward that limit together.

An agent that reads Linear issues, asks the team's own app who owns each one and writes a Word summary would use a Linear MCP server, one custom tool and the `docx` skill alongside the prebuilt toolset.